**Why a repeated Claude Agent SDK query still writes to the prompt cache**

Seeing some cache writes on a repeat run is expected. One query passes through a tool-calling loop of several API requests, and every request lengthens the cached prefix, so the write count stays above zero. The pattern to look for is writes falling and reads rising, starting from a cold first run that is mostly writes and a second run that is mostly reads. In the Python Claude Agent SDK, the two counts appear in `ResultMessage.usage` as `cache_creation_input_tokens` and `cache_read_input_tokens`.

```python
# result: the ResultMessage that ends a run
usage = result.usage or {}
writes = usage.get("cache_creation_input_tokens", 0)
reads = usage.get("cache_read_input_tokens", 0)
```